The funding-digest skill in the partner-built S&P Global plugin (anthropics/financial-services) has guidance for very large and very thin company universes. For multi-sector digests with 100+ companies, it batches all API calls in groups of 15–20 and favors depth on notable deals over completeness on minor ones. When competitor expansion, which starts from a sector's seed companies, returns very few results, those seeds may be too niche, so the skill adds 2–3 more well-known names and re-expands.